**Starting a new Claude Tag bundle from code**

Before a support team's Slack channel can get billing and status lookups through a bundle, the bundle has to exist. A name in `display_name` is enough to make one, and you may add a `description` and `instructions` for Claude:

```json
{"display_name": "Support tools", "description": "Billing and status lookups for the support team"}
```

The result holds nothing yet and is attached to no channel, so contents and attachment are separate steps. The call that accepts this body is `POST /v1/organizations/claude_tag/bundles` in the Claude Tag API, which is in beta for organizations on a Claude Enterprise plan.